On a freshly wiped laptop, a graduate student opens the workshop notes on comparing models and finds that they begin as if the benchmark were already working. He has installed nothing yet.

The tau2-bench reference of the eval-audit-and-sweep skill, from the Picking the Right Model workshop in anthropics/cwc-workshops, assumes two things: Sierra's tau2-bench is installed, and the 1-task smoke test passes. If either is untrue, the reference sends the reader to the workshop's `TAU_BENCH_SETUP.md`. It also gives a short version. The student clones the repository, moves into it and installs it inside a fresh Python 3.12+ venv (virtual environment):

```bash
git clone https://github.com/sierra-research/tau2-bench
cd tau2-bench
pip install -e .
```

After that he puts `ANTHROPIC_API_KEY` in `.env`. Once the 1-task smoke test passes, the rest of the reference applies to his setup.